**Q: Install commands for Anthropic's legal plugin?**

A: The Legal Productivity Plugin takes two commands, run in this order:

```
claude plugin marketplace add anthropics/knowledge-work-plugins
claude plugin install legal@knowledge-work-plugins
```

The first command adds the marketplace hosted in Anthropic's GitHub repository anthropics/knowledge-work-plugins. The second installs the plugin from that marketplace under its short name, `legal`, which is why the identifier reads `legal@knowledge-work-plugins`. Installation is the first of three steps in the plugin's quick start. The remaining two are writing your organization's playbook of standard positions in a `legal.local.md` file and connecting your existing tools via MCP.